A SharePoint administrator hears that Claude misses a spreadsheet which SharePoint search finds. The Microsoft 365 connector for Claude adds isDocument=true to file searches, and he can test whether that filter hides it. He signs in to Graph Explorer as a user who can open the file, consents to Files.Read.All if asked, and runs this, replacing budget with a word from the file that few others contain:

```
POST https://graph.microsoft.com/v1.0/search/query
{"requests":[{"entityTypes":["driveItem"],"query":{"queryString":"(budget)"},"size":100,"sortProperties":[{"name":"LastModifiedTime","isDescending":true}]}]}
```

He repeats it with the filter and the same word:

```
POST https://graph.microsoft.com/v1.0/search/query
{"requests":[{"entityTypes":["driveItem"],"query":{"queryString":"(budget) AND isDocument=true"},"size":100,"sortProperties":[{"name":"LastModifiedTime","isDescending":true}]}]}
```

If an expected Word, Excel, PowerPoint or PDF file shows only in the first result, the search index isn't marking it as a document, and he opens a Microsoft Support case sharing both searches. If neither search returns the file, the filter isn't the cause.